"What exactly do I grant?" asks the cloud administrator of a car-wash chain, whose supply-ordering agent will run its scripts on company infrastructure. The chain uses Claude Platform on AWS.

The process executing those scripts is the environment worker for a Claude Managed Agents (beta) self-hosted sandbox. The IAM principal it runs as needs two separate things:

1. The `AnthropicSelfHostedEnvironmentAccess` managed policy, attached to the principal.
2. A policy the administrator writes, granting two AWS Security Token Service (AWS STS) actions: `sts:GetWebIdentityToken` and `sts:TagGetWebIdentityToken`.

The two STS actions are required in addition to the managed policy, so attaching it is only half of the setup. Both actions belong in the custom policy; one of them alone is incomplete. An environment key from the Claude Console can't stand in for this setup, because such keys don't work on Claude Platform on AWS.